Session volumes survive on disk through a Docker Compose rollback of self-hosted Claude Managed Agents to 0.16.x or earlier, even though those releases don't mount them. When you upgrade again, most sessions get their files back in `/workspace`, in the state that they had before the rollback. The exceptions are archived sessions, deleted sessions, and sessions lost in a database restore: the upgrade deletes their volumes, so they must be copied first.